No confirmation has appeared in the logs since a translation agency's developer replaced the certificate on the connection between Claude and the glossary server. Two minutes have passed, and he is tempted to restart everything.

For an MCP tunnel in Claude Enterprise with your own certificates, the `mcp-proxy` log should show `TLS certificate reloaded` within 2 minutes. When it doesn't, the log points to one of three cases:

- `reload cert failed` appears with no reload after it. The proxy still serves the old certificate, so he corrects the files.
- No failure appears, and he used `mv` or `install` on Docker Compose. He creates both containers again, and they start with the new files.
- No failure appears otherwise. The proxy didn't see the files, so he checks that he wrote them to this install.